**Worked example: a new semester in the law-student plugin**

Suppose a 2L who uses the law-student plugin from Anthropic's claude-for-legal repository is starting Evidence and has finished Contracts. Phrases such as "new semester", "add a class", "update my profile", "change my [thing]" and "customize" are the cues for the plugin's `customize` skill, which edits the student's study profile. Besides current classes, it can adjust learning style, outline preferences, bar prep subjects, seed materials and study session cadence. The student types:

```
/law-student:customize add a class
```

Evidence belongs in the profile's current classes group, which records class name, professor, syllabus path, exam format (closed/open book, essay/MBE/mixed) and cold-call style. Personal details are kept in a different group, the student profile: name, school, year (1L/2L/3L/LLM), bar jurisdiction and enrolled clinics or journals.

The skill's instructions have Claude show the current value, ask for the new one, explain what changes downstream, confirm, and then write to the config. For a new class, the downstream explanation names three other skills. `/outline-builder` will scaffold a new outline for Evidence, `/flashcards` will add a new subject bucket, and `/cold-call-prep` will ask for a seat and a topic when it is invoked for that class. Once the student confirms, the change is written.

Next the student asks to drop Contracts. Here a guardrail applies, because the skill tells Claude never to delete a section of the profile. Claude instead offers to mark the class `[Archived — retain seed materials]` and explains how flashcard and outline behavior changes as a result.